**Same plugin version, two different scan results an hour apart. Which one counts?**

*My dashboard caches what the Claude Plugins API returns. This morning a version's `content_scan` was `errored`; now a fresh read says `completed` with `fail`. I'd already planned around the error.*

Go with the later read. When you read a plugin version again and its content scan shows a different result, the newer result is the one to act on, and the plan you made for the earlier one no longer applies.

In your case, drop the error handling and follow the path for `fail`: read `reason` for the main concern, then either change the files and store a new version, or allow the failed scan in claude.ai.